Most prompts from a municipal meeting-minutes digest are short, but budget hearings produce transcripts that push a single prompt past 100,000 tokens. The digest runs on Claude Haiku 5.5 with inference kept in the US, and the developer's forecast treats the two extra costs as alternatives: long prompts pay the long-prompt price, and short prompts pay the US premium.

The two costs stack. Claude Haiku 5.5 has higher long-context prices for prompts over 100,000 tokens, and the 1.1x multiplier for US-only inference (`inference_geo: "us"`) applies to those higher prices as well. For a budget hearing, the forecast should take the long-context rate first and then multiply it by 1.1. A shorter prompt pays 1.1x the standard rate. A request sent with `inference_geo: "global"` carries no such multiplier, whatever its length.